**Planning memo: configuring a loop that must not get more expensive**

*Objective.* Raise the pass rate of our Claude-powered app through eval hill-climbing (`/claude-api hillclimb`) while holding cost. Settings go in `_state.json`, the file that holds loop state and report config.

*Goal and metrics.* `goal` names what is optimized, in which direction, and what is held. The best round is picked against it.

```json
"goal": {"target": "pass", "direction": "higher", "hold": ["cost_usd"]},
"metrics": [
  {"id": "pass", "kind": "binary", "label": "Pass"},
  {"id": "quality", "kind": "judge"},
  {"id": "verbosity", "kind": "float", "better": "lower"}
]
```

*Where the held number comes from.* Our runner will contain no pricing logic. `cost_usd` is derived from each `results.jsonl` row as `model` × `usage`, plus `judge_model` × `judge_usage` on rows that have them. With the full report viewer on disk, the viewer handles it. Otherwise the per-row calculation happens when results are reported, charging cache writes at 1.25× input, and supplies `$/run` and `spend` in the status table.

*Rates and labels.* A `prices` entry gives a model's input (`in`) and output (`out`) rates, and `perf_fields` sets labels and units:

```json
"perf_fields": [{"id": "cost_usd", "label": "Cost", "unit": "$"},
                {"id": "latency_s", "label": "Latency", "unit": "s"}],
"prices": {"my-custom-model": {"in": 2.0, "out": 8.0}}
```

*Off limits.* `harness_paths` lists harness files such as `eval/run-eval.mjs` and `eval/grade.mjs`. Next to it, `harness_sha` is set solely by the runner under `--approve-harness`; nobody edits that value manually.